**Deployment files for `ant apply` (`deployments/nightly.md`)**

A deployment file defines one Managed Agents deployment for `ant apply`, the command in Anthropic's `ant` CLI (2.18.0 or later) that syncs resources from repository files. It is written in Markdown, at a path such as `deployments/nightly.md`. The frontmatter contains the deployment create body. The Markdown body below the frontmatter is the message that starts each run of the deployment.